**Q: I'm new to this. If I want Claude to look at my Public accounts, my portfolio or my orders, which Public Holdings tools are the relevant ones?**

Five tool names in the Public Holdings connector relate to accounts, portfolio and orders. Public Holdings is the Claude marketplace connector that brings a Public investment portfolio into Claude, and it lists these:

- `get_accounts`
- `get_portfolio`
- `get_history`
- `get_order`
- `get_orders`

Notice that orders appear twice, once in the singular as `get_order` and once in the plural as `get_orders`; they are listed as two separate tools. Also keep `get_history` apart from `get_price_history`, a different tool that belongs with the connector's market data.